Three dashboards at a streaming startup report three different churn numbers, and the product manager wants one written definition that Claude can use when it analyzes company data. She asks what a complete definition should contain.

The data-context-extractor skill answers this in its Reference File Standards. The skill comes with the data plugin in Anthropic's anthropics/knowledge-work-plugins repository and builds data analysis skills tailored to one company. Its standards say metrics documentation should include five items:

- **Metric Name**: a human-readable name
- **Definition**: a plain English explanation
- **Formula**: the exact calculation with column references
- **Source Table(s)**: where the data comes from
- **Caveats**: edge cases, exclusions and gotchas

For her churn metric, the Formula would name the columns used in the calculation, and the Caveats would record any exclusions that apply.